**Top-level structure of `differentiation.json`**

`differentiation.json` in Anthropic's k12-lesson-differentiation skill has three top-level parts. The `theme` carries a `primary` color. The `shared` block holds content that is registered once. The `documents[]` array has four entries, each authored as free-form `sections`, where a section is a `heading` plus `blocks`.

```
theme: {primary: "#…"}
sections[]: {heading, blocks[]}
```

A filled-in worked example ships with the skill as `references/example_differentiation.json`.